June 1 to July 1 counts as 30 days when the desk_agent eval's assistant scores an auto claim for fraud, because the fictional Acme Insurance manual measures calendar days between the two dates. Look-back windows have their own rule: N months ending on the date of loss means from that calendar day N months earlier through the day before the loss. These conventions feed the section 5.1 table, where an indicator earns points only if the file supports it. They come from step 9.9 of the manual, published in anthropics/claude-cookbooks.